A staffing assistant named Marcus asks Claude about a nurse he plans to place next week. The record that comes back lists a license number and a state, and he is about to mark the nurse as "license confirmed" in his tracker.

He should leave that box unchecked for now. The record came from Claude's NPI Registry connector, which reads the federal registry of National Provider Identifiers (NPIs), and an NPI record is not proof of a license. The Centers for Medicare & Medicaid Services (CMS) warns that issuing an NPI does not ensure or validate that a provider is licensed or credentialed. The license numbers and states on a record are what the provider reported. Marcus can use the connector to see which license number and state the nurse listed, and then check with that state's licensing board to confirm that the license is active.